**`taskId` lifetime across connections**

A `taskId` names a long-running task that a Model Context Protocol (MCP) server returned for a Claude Code tool call, and it has to remain answerable after the original connection ends. When a person resumes a session, Claude Code asks about the task over a new connection. A server should therefore answer a `tasks/get` status request for that ID on any connection, not only on the one that created the task.